Criteria that Anthropic approved in writing, if you have any, remain available for a customer ("end customer") whose name and domain both turn up nothing. A hit needs scrutiny too before you treat the customer as eligible for zero data retention (ZDR) on Claude Platform. After a hit on legal name alone, verify that the listed company is the one that has the agreement with you. After a hit on domain, the customer qualifies only if the legal name shown is that contracting company. These are the result rules for Anthropic's ZDR eligibility list.